**More reliable and more fluent multilingual output**

Reliability and fluency each have a prompting technique in multilingual work with Claude. For reliability, the prompt states what language the input is in and what language the output should be in, even though Claude is able to detect the target language on its own. For fluency, the prompt requests "idiomatic speech as if it were a native speaker." Anthropic groups both under the best practice of providing clear language context.